The cold outreach email example in the Brand Voice plugin, a Tribe AI plugin for Claude Cowork, sets its three tone settings as follows. Energy is high, meaning active language, short sentences and urgency. Formality is medium, described as professional but conversational. Technical depth is low, so the email talks about outcomes and impact rather than describing features. For terminology, the fictional sample uses "buying signals" and "pipeline", which are industry-specific but accessible to a VP of Sales.